"If someone copies one of our sign-in tokens, can they present it a second time?" Amara, a security analyst, asks this while reviewing how her company's workloads authenticate to its Anthropic organization.

Part of the answer is the `check_jti` boolean on the `anthropic_federation_issuer` data source in the Anthropic Terraform provider (public beta). It shows whether the jwt-bearer exchange enforces JTI single-use, which is replay protection, for tokens from that issuer. JTI refers to the `jti` claim, the identifier that a JWT can carry.

There is a condition that Amara must not miss. The check applies only to assertions carrying a `jti` claim, and tokens without one are accepted without single-use enforcement. A value of `true` therefore does not cover tokens that lack the claim, so she also has to confirm that her identity provider includes `jti` in the tokens it issues.